**Can I compare `web_search_count` for early and late November 2026?**

*I'm writing a month-end report from List User Activity in the Claude Enterprise Analytics API, and want a first-half versus second-half trend.*

Be careful, because the two halves were counted differently. The top-level `web_search_count` used to leave out some searches: it did not count every search tool that Claude uses in chats. A fix announced on November 23, 2026 included those searches, so the value can be higher.

The fix applied to data for November 17, 2026 (UTC) and later, and earlier days were not recounted. An apparent rise at that boundary can therefore come from the counting. Most of the added searches came from Chat and Cowork unified. Re-pull any days from November 17 that you fetched before the fix.